`permission_mode` and `can_use_tool` (TypeScript: `permissionMode` and `canUseTool`) are Claude Agent SDK settings that both map to `permission_policy` in Claude Managed Agents (beta). The policy is set per tool and accepts `always_allow`, `always_ask`, or `auto`. When a call pauses for your approval, your client sends a `user.tool_confirmation` event. Be aware that with `auto` the server evaluates each call, and one it evaluates as safe runs without reaching your client. Java and PHP write the field as `permissionPolicy`, while C# and Go write `PermissionPolicy`.